A colleague sent Beatriz, a Windows administrator at a shipping agency, a list of raw key names to set for Claude Desktop. Her policy editor shows friendly labels, and she has been guessing which label matches which key.

A Claude Desktop configuration template, the value-free list of settings that a management tool can set, shows each setting under a display name. In the Group Policy (ADMX) template, the setting's help text gives its key, so she can open the help text and match it to her list.

The help text carries two more things worth reading before she sets a value. It says when a setting applies in one mode only, and it says when setting it opens Claude Desktop in third-party mode.